Web search and web fetch (retrieval of a page from its URL) both count toward the usage limits of a free Claude account, which reset every five hours. Three habits conserve capacity:

- **Direct links:** before asking Claude to analyze a long article by URL, consider whether the full analysis or just key points is needed.
- **Toggle:** disable web search in conversations that don't require current information. The new Claude experience has no such toggle.
- **Focus:** use web search for queries where up-to-date information is essential.